Three internal services at a telecom operator run on three different models: a network-planning agent on Claude Fable 5.1, a verified security team's tool on Claude Mythos 5.1, and a contract reviewer on a Claude Opus model. The platform engineer expects to hunt down separate upgrade instructions for each.

A single document serves all three. The Claude Fable 5.2 and Claude Mythos 5.2 migration guide gives step-by-step instructions for either target, starting from Claude Fable 5.1, Claude Mythos 5.1 or a Claude Opus model.

Two conditions shape the plan. `claude-mythos-5-2` is available only to organizations verified through Anthropic's verification programs. For the contract reviewer, the latest Claude Opus model is the starting point for most workloads, and `claude-fable-5-2` makes sense when evals on a Claude Opus model at higher effort still miss the requirements.